Before approving a new email assistant, Marta, a Microsoft 365 administrator at an engineering firm, draws a diagram of how it reaches employees' mail. One box is empty: where does the credential for the mailbox go?

In Claude for Outlook, access takes two paths. The email or calendar event that the user has open is read through Office.js. Anything that spans the mailbox or calendar goes through Microsoft Graph, including retrieving a thread, searching, looking up free/busy times, and moving or flagging messages.

Every Graph call runs in the user's browser. The Graph access token remains in the browser's MSAL cache and is never sent to Anthropic, so Marta can draw that box on the user's side. The mailbox content that Claude reads is a separate matter: where it goes depends on whether the add-in connects directly to Anthropic or through a third-party platform.